**Is Claude Code only for writing new features? What else can I hand it?**

New features are one use among several. Describe a feature or a bug in natural language and Claude Code works on it, as in "add input validation to the user registration form" or "there's a bug where users can submit empty forms - fix it". It can also refactor code, write unit tests, update documentation such as a README, and review your changes:

```text
refactor the authentication module to use async/await instead of callbacks
```

```text
write unit tests for the calculator functions
```

```text
update the README with installation instructions
```

```text
review my changes and suggest improvements
```